A consultant inherits a client system that was built months ago from Anthropic's older example code. Before planning an upgrade, she wants to compare the client's files against the original, but the folder on the main branch holds only a notice that the code has moved.

The client built on the self-hosted sandboxes examples for Claude Managed Agents, Anthropic's hosted runtime for stateful, tool-using agents. The current examples are in the anthropics/claude-quickstarts repository. The last version of the code that lived in anthropics/claude-cookbooks is at commit `a4b0d89`, under `managed_agents/self_hosted_sandboxes`:

```
https://github.com/anthropics/claude-cookbooks/tree/a4b0d89061bc65769fea7947c080b3b11d938515/managed_agents/self_hosted_sandboxes
```

Browsing that commit gives her the final cookbook version to compare against. She should expect differences from the quickstart, including the old names `cf/` and `cf-worker/`, which became `cloudflare-containers/` and `cloudflare-worker/`.